**My saved chat history includes Claude's thinking blocks. How do I pass them to the token counter in Python?**

Put them in the assistant turn's `content` list: a `thinking` block carrying `thinking` and `signature` fields, then the `text` block. Add the `thinking` parameter to the call. This Python SDK example uses Claude Opus 5.6, with the signature shortened:

```python
import anthropic

client = anthropic.Anthropic()

response = client.messages.count_tokens(
    model="claude-opus-5-6",
    thinking={"type": "adaptive"},
    messages=[
        {"role": "user", "content": "Is 91 a prime number?"},
        {
            "role": "assistant",
            "content": [
                {
                    "type": "thinking",
                    "thinking": "Check the small divisors first...",
                    "signature": "EuYBCkQYAiJA...",
                },
                {"type": "text", "text": "No, 91 is 7 times 13."},
            ],
        },
        {"role": "user", "content": "What about 97?"},
    ],
)

print(response.json())
```

The reply has the form `{ "input_tokens": 88 }`, with a number that depends on your content. Earlier-turn thinking is included only on models that keep all prior turns; on models that keep only the last turn, the API strips it.